**We deployed our Claude Enterprise MCP tunnel with `kubectl apply`. I assume I have to rerun setup to fix the tunnel ID?**

No. An install made with `kubectl apply` always uses the option where you provide your own server certificate, and the setup component doesn't run with that option. That holds for any install that uses its own server certificate.

Deploying a corrected domain or ID on such an install means checking your certificate against the correct domain, renewing it if a check fails, and applying the change in the cluster. Removing the stored domain and running setup again belongs to the other path, for server certificates that setup issues. If yours is a research preview tunnel in claude.ai, these steps require release 3.0.0 or later.